`status.type` is a field in the Safety Case file, the JSON file that Anthropic writes to your Case bucket in Enterprise Frontier Safeguards (beta) to request an investigation of messages. If it still reads `open` a day after you wrote your response file, compare that response with the rules for a valid file and replace it. Those rules include a `case_id` that matches the file name, plain JSON of at most 256 kB and no byte order mark. Anthropic doesn't tell you when a response file is invalid, so this check falls to your team.